After an hour of planning a spring menu with Claude, a restaurant owner has supplier research, draft dish descriptions and a list of calls to make. He worries that all of it sits inside one chat and wants somewhere lasting to keep it.

The Craft plugin on the Claude Marketplace is described as addressing this problem. According to its listing, Craft gives Claude a persistent workspace, meaning a place whose contents outlast a single chat. The listing names four uses for it: saving research, drafting content, tracking to-dos and organizing everything into folders. The owner's supplier notes fit the first, his dish descriptions the second and his calls the third, with folders to sort them. The purpose, in the listing's words, is "so your best thinking lives beyond the conversation."